**Q: I re-entered my API key while my keyring was unavailable and it worked after a restart. A few days later the same banner came back. Why didn't the fix stick?**

Claude Desktop on third-party (3P) encrypted the key in between. When you enter a key while the operating system's secure storage isn't available, the app saves it unencrypted and uses it after a restart. At the next launch where secure storage is available, the app encrypts that key. From then on it needs secure storage to decrypt it, so a later launch without secure storage shows **Claude can’t read your saved key** again. When that happens, restart the app once secure storage is available instead of typing the key in another time.